**Q: Writing raw HTTP calls against Claude Managed Agents, no SDK. Do the thread endpoints need a special header, or did that go away on the cloud platforms?**

It hasn't gone away. Session threads, the per-agent threads inside a multiagent session, are part of the Claude Managed Agents beta, and using them requires the beta header `managed-agents-2026-04-01`.

Switching platforms doesn't get you out of beta. Four platforms offer the feature, and its status is the same on each:

| Platform | Status |
| --- | --- |
| Claude API | beta |
| Amazon Bedrock | beta |
| Claude Platform on AWS | beta |
| Claude Models on Google Cloud (Anthropic managed) | beta |